**Getting more than 128K output tokens from Claude Sonnet 5.6**

*Need ~200k tokens in one response. Sonnet 5.6 plus the 300k beta header?*

Claude Sonnet 5.6 is not among the models listed for that beta. The `output-300k-2026-03-24` beta header allows up to 300k output tokens on the Message Batches API for these models:

- Claude Opus 5.5, Claude Opus 5, Claude Opus 4.8, Claude Opus 4.7, and Claude Opus 4.6
- Claude Sonnet 5.5, Claude Sonnet 5, and Claude Sonnet 4.6
- Claude Haiku 5.5

The published max output for Claude Sonnet 5.6 is 128K tokens, the synchronous Messages API limit. For a 200k-token response, choose one of the listed models, submit the request through the Message Batches API, and include the beta header.